**Starting a project in the same role every time**

Beatriz teaches a programming course and keeps a repository of student submissions. Each time she works there she wants the reviewer role, so she made a shell alias with the right launch option, and she keeps forgetting to use it.

Claude Code's `agent` setting replaces the alias. It makes a subagent, a specialized assistant with its own system prompt and tool access, the default for sessions in a project, so the whole session runs as that subagent. Beatriz adds this to `.claude/settings.json`:

```json
{
  "agent": "code-reviewer"
}
```

She can still choose a different role for a single session. The `--agent` CLI flag overrides the setting when both are present, so this command runs the session as the built-in `Explore` subagent instead of `code-reviewer`:

```bash
claude --agent Explore
```